Version 2.10.0 of the Anthropic CLI (`ant`), to take one example, would meet the 2.6.0 minimum of one platform step and miss the 2.15.0 minimum of another. The higher minimum belongs to Amazon Bedrock, chosen through `--bedrock-region` or `ANTHROPIC_BEDROCK_REGION`. The lower one belongs to Microsoft Foundry, chosen through `--foundry-resource`, `ANTHROPIC_FOUNDRY_API_KEY` or `ANTHROPIC_FOUNDRY_AUTH_TOKEN`. Exporting nothing but `ANTHROPIC_FOUNDRY_RESOURCE` leaves Foundry unselected.